**Q: I assumed the Claude Cookbook synthetic test data recipe needs a few real examples before it can produce anything. I have none yet. Am I stuck?**

A: You can start with none. In the Python recipe "Generate synthetic test data for your prompt template", "golden examples" are optional, and the `USER_EXAMPLES` list begins empty. If you do have examples, each one is a dictionary that maps every template variable name (a `{{NAME}}` placeholder in your prompt) to an example value. The code that collects them with `input()` is commented out by default, so uncomment it to enter values. In it, `variables` is the set of names found in your template:

```python
USER_EXAMPLES = []
# if input("\nDo you want to provide an example value for your variables? (y/n): ").lower() == 'y':
#     example = {}
#     for var in variables:
#         example[var] = input(f"Enter an example value for {var}: ")
#     USER_EXAMPLES.append(example)
```